**Troubleshooting Screen Shares in the Zoom Video SDK for Windows**

The Zoom plugin's video-sdk skill (anthropics/knowledge-work-plugins) has a Windows screen share guide that lists five common issues, each with a cause and a solution. In what follows, `pShareAction` is the `IZoomVideoSDKShareAction*` and `pUser` is the `IZoomVideoSDKUser*` that the SDK passes to the `onUserShareStatusChanged` callback.

**The share is not visible.** The guide blames a call to `user->GetShareCanvas()`. The canvas should come from the callback's share action instead, through `pShareAction->getShareCanvas()`, and never from the user object directly.

**Multiple shares are not handled.** This happens when the app does not track shares by share action. A user can have several share actions active at once, so the remedy is a map keyed by `IZoomVideoSDKShareAction*`.

**The share doesn't update.** An app that ignores the Resume status shows this symptom. Subscribing on `ZoomVideoSDKShareStatus_Resume` as well as on `ZoomVideoSDKShareStatus_Start` is the listed fix.

**The app crashes on session leave.** Subscriptions were left in place. The app should call `unSubscribeWithView` before cleanup, going through its tracked share subscriptions and unsubscribing each one.

**The user can see their own share.** The app is not filtering out the local user. The check is `pUser == session->getMyself()`, with an early return when it holds:

```cpp
IZoomVideoSDKUser* myself = session->getMyself();
if (pUser == myself) {
    return;  // Don't subscribe to our own share
}
```

Two of these fixes work together: the map that solves the multiple-share problem is also the collection that the app iterates over when it unsubscribes on session leave.